Where in the organization's transparency log (beta) does a given record of Anthropic personnel access sit? The `anthropic_access` activity, read from the Compliance API Activity Feed under Access Transparency, answers with an integer that starts counting at zero. An event without a leaf in that append-only, signed log leaves the value out altogether, so readers should treat it as optional. The field holding this position is `transparency_log_leaf_index`.